**`browser_toolset_20260801` alongside other tools**

`browser_toolset_20260801`, the Claude API's browser use tool, can be declared in the same `tools` array as your own custom tools and other Anthropic-provided tools. Any version of the computer use tool that your model accepts is included in that allowance. The browser and computer tools operate independently of each other and measure positions differently: browser coordinates are viewport pixels, and computer coordinates are desktop screenshot pixels.